`agent_with_overrides` stands beside two other ways of filling the `agent` parameter at session creation in Claude Managed Agents: a string ID and a `{"type": "agent"}` object. It replaces parts of the agent's configuration for that one session and creates no new agent version. Prefer it to an agent update when the change, such as a different model or an extra tool, is meant for a single session. A Python SDK example with a different model:

```python
session = client.beta.sessions.create(
    agent={
        "type": "agent_with_overrides",
        "id": agent.id,
        "model": "claude-opus-5-6",
    },
    environment_id=environment_id,
)
```